**Claude Cookbooks and the Developer Console as learning tools**

The Claude Cookbooks and the Developer Console, with its prompt generator tool, were the two main interactive ways to learn to use Claude. That pairing comes from a reference answer in the evaluation set of the Claude Cookbook guide "Retrieval augmented generation" (July 2, 2024). In the guide's recorded evaluation, an answer that mentioned only the Cookbooks was marked incorrect for leaving out the Developer Console.